**Q: I've built plenty of REST services, and now I need one that speaks FHIR and checks incoming clinical data. Does the FHIR Developer skill in Claude Code go beyond the data model into API design and validation?**

It covers both. The FHIR Developer agent skill provides Claude Code with RESTful API patterns and validation implementation patterns for HL7 FHIR R4, the healthcare data exchange standard. The API patterns apply to building your FHIR-compliant REST API, and the validation patterns apply to implementing checks on clinical data. Claude Code also gets knowledge of resource structures and cardinality rules (which fields are required and which are optional) from the same skill.